Terminal access is the Claude Code capability for running commands. Claude Code is Anthropic's coding assistant for the command line, and with terminal access it runs commands directly from the conversation that the developer is having with Claude. It is one of four kinds of capability in the product, next to file operations, web access and support for MCP servers.